**Update External Key and Google Cloud keys**

Update External Key in the Claude API (`POST /v1/organizations/external_keys/{external_key_id}`) places a permanent limit on external key configs that use a Google Cloud key: the key's provider and its `key_name` cannot be changed at all. This holds whether or not any workspace references the config. It goes further than the general rule, under which `geo` and `provider_config` lock only after a workspace references the config. The `display_name` of a Google Cloud key stays editable.